Everyone on the support desk of a shipping-rate assistant remembers the order with split pallets, two carriers and a mid-route address change. It is missing from the developer's test set, which holds only single-parcel lookups. On that set, every reasoning depth scores the same, and he is ready to ship the cheapest.

A Claude API effort sweep, which compares cost and quality across values of `output_config.effort`, should include a hard case that the team already knows about. Cost-quality curves are flattest on easy tasks, so a set of simple lookups tends to hide the gap between levels. The hard tail of a workload is where higher effort earns its cost. He adds the split-pallet order to the sample, reruns every level, and reads that row before deciding.